**Newbie here. Someone told me to "just ask for the tool" on Claude Sonnet 5.5. What does that look like, and can I skip error handling afterwards?**

Claude Sonnet 5.5 returns a 400 error when `tool_choice` tries to force a call, so you keep that Messages API parameter at `auto` and name the tool in a `user` message:

```json
{
  "role": "user",
  "content": "What's the weather like in London? Use the get_weather tool in your response."
}
```

Don't skip the check. This wording is a request, and nothing enforces it: Claude Sonnet 5.5 might reply without calling `get_weather`. After each response, go through the content for a block whose `type` is `tool_use`, which is how a tool call appears, and give your application a path for the case where no such block is present.